**A teammate told me the Common Room plugin has Claude flatly refuse to research any account outside my segments. True?**

That is mistaken. The plugin's `Me` context guide has Claude point out the mismatch and ask you whether to continue. When a user asks about an account that is not in their segments, Claude is told to note: "This account doesn't appear to be in your segments — would you still like me to research it?" Your segments are the ones returned by Common Room's `Me` object, which represents the currently authenticated user, and they correspond to the "My Segments" tab in the product. The wording leaves the decision about researching the account with you.